Every morning a startup founder restarts his laptop, reopens the tool that exposes his local server to the internet, and finds that his in-progress Zoom add-on no longer loads. The public address has changed overnight.

The Zoom Apps SDK preflight runbook, part of the partner-built Zoom plugin in the anthropics/knowledge-work-plugins repository, addresses this under local development. A Zoom App under development should use a stable HTTPS tunnel, such as ngrok or an equivalent, and the Marketplace config must be updated whenever the tunnel URL changes.

The runbook's blank panel triage ties in here, since one of its checks is that the local tunnel URL in the app config matches the currently active tunnel. The founder should move to a tunnel with a stable HTTPS address, and on any day the URL does change, update the app's Zoom Marketplace configuration to match.